**The `token` parameter of the revocation endpoint**

`token` accepts either an access token or a refresh token at `https://auth.claude.com/v1/oauth/revoke` in Claude Platform OAuth (beta). Its effect reaches past the value sent: the connection that the token belongs to ends, along with all of that connection's tokens. One case differs. An access token from a connection approved with the deprecated `org:billing_attribution` scope ends alone, and the connection continues. Ending that connection requires `connection_id` or `user_profile_id`.